`--debug` output from the `ant` CLI, the command-line tool for the Claude API, has API keys redacted. The flag prints the HTTP request and response for a command, but the key's value is replaced with a placeholder. Running `ant --debug beta:agents list` shows the authorization header in this form:

```text
Authorization: Bearer <REDACTED>
```

The header name and the `Bearer` scheme stay visible, and the credential itself is hidden.